**Bug ticket: the first response block has no text after a calendar server is added (Python SDK, `claude-opus-5-6`, beta)**

**Reported behavior.** Code that reads `response.content[0].text` stopped working once the app began adding an MCP connector server partway through a Claude Messages API conversation.

**Request, which is correct:**

```python
client = anthropic.Anthropic()

response = client.beta.messages.create(
    model="claude-opus-5-6",
    max_tokens=1024,
    betas=["inline-tools-2026-09-15", "mcp-client-2026-09-15"],
    mcp_servers=[{"type": "url", "url": "https://mcp.example.com/calendar",
                  "name": "calendar", "authorization_token": "YOUR_TOKEN"}],
    tools=[{
        "name": "get_weather",
        "description": "Get the current weather for a location.",
        "input_schema": {
            "type": "object",
            "properties": {"location": {"type": "string", "description": "City name"}},
            "required": ["location"],
        },
    }],
    messages=[
        {"role": "user", "content": "What is on my calendar tomorrow?"},
        {"role": "system", "content": [{
            "type": "tool_addition",
            "tool": {"type": "tool_definition",
                     "definition": {"type": "mcp_toolset", "mcp_server_name": "calendar"}},
        }]},
    ],
)
```

`get_weather` remains in `tools`, which needs no edit, and the toolset arrives in a system message after the user turn. The beta headers are also right: `inline-tools-2026-09-15` plus exactly one `mcp-client` header. `mcp-client-2026-11-21` could replace `mcp-client-2026-09-15`, but the two must not be sent together, and the one chosen should be checked against what the platform accepts.

**Cause.** For every server whose tool list the API fetched, the response begins with an `mcp_tool_listing` block. Position zero is therefore a listing and not the answer.

**Fix.** Dispatch on `type`:

```python
for block in response.content:
    if block.type == "mcp_tool_listing":
        print(block.mcp_server_name, [tool.name for tool in block.tools])
    elif block.type == "text":
        print(block.text)
```

**Rejected fix.** One suggestion was to strip the listing out of the stored history. The assistant message should go back unchanged on the next turn, with both beta headers still present, because the API then takes the tool list from the `mcp_tool_listing` block and does not query the server again. A team that wants to choose the list itself should pin the MCP server's tool list.